**Letting users skip the modal on external links**

To spare Claude users a confirmation modal on links to certain external destinations, a developer puts those destinations on an allowlist. That ability comes with a listing in Anthropic's directory, so it applies to directory connectors. An MCP server that people add by URL as a custom connector has no allowlist option. The modal being skipped is the external link confirmation.